Priya, a freelance Mac developer, has Claude Code click through her app after each build. She would like to answer email meanwhile, but Claude takes over the whole screen, so she waits.

She is using computer use, the Claude Code CLI feature that lets Claude open apps, click, type and see the screen. It needs macOS 14 or later and an interactive session. It is offered on Pro, Max and Ultra plans, and in public beta on Team and Enterprise.

Whether she can keep working depends on two versions. With macOS 15 or later and Claude Code v2.1.340 or later, Claude works in the background and the Mac stays usable. If either is older, Claude takes full control of the screen while it works. Priya is on macOS 14, so updating Claude Code alone won't help; she needs macOS 15 too. `claude --version` shows her Claude Code version.